**Restarting after a poll that stopped partway**

Say the 06:00 poll of Claude Compliance API remote sessions (Claude Enterprise) finished, while the 09:00 poll crashed before fetching its transcripts. Only the earlier one counts, since completion means paging to a `null` `next_page` and retrieving transcripts. A first default-order listing qualifies too. The next poll therefore begins near 04:00, roughly 2 hours before that recorded start. Don't resume from the latest `updated_at` seen, because long turns can lag 1 hour or more and times can be stored out of order. Put the 04:00 value in `updated_at.gte`.